Amara, a solutions consultant, asked Claude for a deal prep artifact, a brief to scan before a sales call. The content was useful, but the look was ordinary, and she began restyling it by hand.

The fix belongs in the prompt. Design-quality cues such as "top-tier design" or "industry-leading aesthetic" set the quality bar and push Claude toward stronger execution than its default output. Amara adds the cues right after her request for the artifact, for example: "Create an artifact I can scan before my next call to feel the most prepared. This artifact should follow top-tier design standards. Create an industry-leading MedTech company meets top creative agency aesthetic." Her earlier prompt described only the deal and the data she wanted, with no such markers, so it left Claude at its default output.